Gusto and QuickBooks Payroll are peers in the month-end-prep skill of Anthropic's Small Business plugin. Step 5a of the skill reads the month's payroll totals from whichever is connected and checks them against the accounting ledger. The cross-check adds net pay, employer taxes and contractor wages, then compares the sum with the ledger's payroll expense lines for the month.